Priya leads operations at a small investment firm. Her managing partner has asked her to find out whether AI could carry part of the team's work in the background, and she wants one place to start that connects the general idea to finance in particular.

An on-demand webinar called "Building Long-Running Agents for Finance with Rogo and Claude" takes up that question. Anthropic and Rogo present it together. They explore two things: what makes long-running, event-based agents possible, and how Rogo brings such agents into real financial workflows. These are agents that run in the background, wake up when something happens and continue work without a person prompting them.

The featured speakers are Nathan Wu, of Applied AI at Anthropic, and Strib Walker, Head of Product at Rogo. Since the session is on demand, Priya can watch it at a time she chooses.